Server-side refusal fallback for Claude Fable 5.2 (`claude-fable-5-2`) hands a refused request to another model on the Claude API's side. The Anthropic Ruby SDK enables it on the beta messages call with a pair of settings. One is the beta header `server-side-fallback-2026-07-01`. The other is the list of fallback models, such as `fallbacks: [{model: "claude-opus-4-8"}]`, which names Claude Opus 4.8. Both are required.

```ruby
client.beta.messages.create(
  model: :"claude-fable-5-2",
  max_tokens: 16000,
  messages: [{ role: "user", content: "Explain this log file" }],
  fallbacks: [{model: "claude-opus-4-8"}],
  betas: ["server-side-fallback-2026-07-01"]
)
```